# Design note: shared Claude Code settings for a skill-heavy repository

**Goal.** Keep plan files inside the repository and keep our many skills discoverable. Both keys below are allowed in any Claude Code settings file, so they go in the project's `.claude/settings.json`.

```json
{
  "plansDirectory": "./plans",
  "skillListingBudgetFraction": 0.02
}
```

## Decision 1: where plans live

Claude Code writes plan files while in plan mode. With `plansDirectory` unset they go to `~/.claude/plans`. The key is a string that Claude Code resolves relative to the project root, so `"./plans"` places them in the project.

Two alternatives were rejected because Claude Code would fall back to `~/.claude/plans`:

- `"../plans"`, a sibling folder, resolves outside the project root.
- `"docs\\plans"`, the Windows-style spelling, leaves a backslash in the resolved path, which triggers the fallback on macOS, Linux, and WSL. Should we move plans under `docs`, the value will be `"docs/plans"`, which is fine on Windows too.

## Decision 2: how much context skills may use

Claude receives a listing of skill names and descriptions each turn, and Claude Code limits it to a fraction of the context window. Once the listing is too large, all names remain while descriptions of the least-used skills are dropped. Those skills stay invocable, yet Claude is less likely to select them unprompted.

`skillListingBudgetFraction` sets that fraction. Valid values are above `0` and up to `1`, and the default is `0.01`, or 1%. We chose `0.02`, paying more context on every turn in exchange for more visible descriptions.

## Review

Before changing the fraction again, run `/doctor` to see the listing's context use and its largest contributing skills.